**Q: As a PI reviewing a student's output from the Bio-Research plugin's risk assessment skill, what should I expect on the second page?**

Page 2 of the Risk Assessment Document is the Risk Mitigation Plan. In Anthropic's Bio-Research plugin it covers the top 3 high-risk assumptions, each stated clearly with its current risk level and timeline, why the risk exists, a mitigation strategy, and a go/no-go experiment (its design, success criteria, timeline, and what happens if it fails). A revised timeline follows this template:

```
Month 0-6:   [Early go/no-go experiments]
Month 6-12:  [Based on go/no-go results]
Month 12-18: [...]
Month 18+:   [...]
```

The page also carries contingency plans, such as a Plan B if assumption X fails, and notes the multiple paths by which the project can succeed.